**Retrying a bucket after fixing it**

Suppose an end customer has corrected a problem with their Cloud Storage bucket, such as a `label_mismatch`, after the region stopped retrying verification for Claude on Google Cloud's Agent Platform. To get the bucket verified, send that region a bucket once more; resending the identical bucket is enough to start verification again. This is the recovery step for a region whose storage status has `type: "failed"` (`BetaGoogleManagedStorageRegionFailed`) in a user profile's Google-managed data controls, a beta part of the Claude API.